The analyst handoff template in the prospect-intake skill of Anthropic's Claude for Financial Advisors plugin opens with the title "[Prospect Name] — Analyst Handoff". The line beneath carries the prepared date, the advisor's name and a distribution marking:

```
# [Prospect Name] — Analyst Handoff
**Prepared:** [date] · **Advisor:** [name] · **Internal use only — not for prospect distribution**
```

A footer closes the template by stating that the document does not route through /compliance.